A regional railway's delay-announcement writer calls the Claude API with its SPIRE identity. No public discovery endpoint exists, so SPIRE's JWT signing keys are registered inline on the Anthropic federation issuer. A developer has a calendar reminder to refresh them and wants software to take over without opening anything to the internet.

The automation for this Workload Identity Federation setup has two parts. On SPIRE Server, configure a BundlePublisher plugin with `format = "jwks"`, choosing `aws_s3`, `gcp_cloudstorage` or `k8s_configmap`. On every rotation, the plugin pushes the JWT signing keys to that external storage.

The plugin's work ends at the storage, so the second part is to update the issuer's inline keys through Anthropic's Admin API. That update should add a new key before workloads present it and remove superseded keys once their tokens have expired, because stale inline keys stay trusted indefinitely.